A product manager at an online tutoring company wants a program that joins video lessons from a server with no screen, records them, and produces live captions. She needs to know whether one library can cover all of it.

The Zoom plugin's video-sdk/linux skill describes the Zoom Video SDK for Linux as a C++ library optimized for this kind of work. Headless bots are supported with Docker or WSL, with no display required. Cloud recording saves sessions to Zoom cloud, and live transcription provides real-time speech-to-text.

The skill's list goes further. Raw data access captures YUV420 video and PCM audio. Raw data injection feeds custom media in through a virtual camera or mic. Screen-share data can be captured or injected. Live streaming sends output to RTMP endpoints. If the company later wants a desktop window, the library also offers Qt/GTK integration.